**Close and cash compared: two areas that BlackLine automates**

The Claude Marketplace tagline for BlackLine Systems, an agentic finance and accounting platform powered by Claude, is "Audit-ready AI for every finance and accounting process, from close to cash." Its listing describes one capability for the close and another for cash. The close is the work of finalizing the books for a period, and it belongs to the record-to-report cycle, which runs from recording transactions to reporting results. Invoice-to-cash runs from billing a customer to receiving and recording the payment.

| | Financial close | Invoice-to-cash |
|---|---|---|
| Label in the listing | "Accelerate the financial close" | "Optimize invoice-to-cash operations" |
| What BlackLine does | Automates the activities | Streamlines the activities |
| Activities named | Reconciliations, transaction matching, consolidation and other record-to-report activities | Collections, cash application, credit and risk management, dispute resolution |
| Stated aims | Less manual effort, faster resolution of exceptions, better financial accuracy | Improved working capital, accelerated cash flow, reduced days sales outstanding |

The two sets of aims differ in kind. For the close, BlackLine's listing speaks of effort, exceptions and accuracy. For invoice-to-cash, it speaks of money and timing, including days sales outstanding, the average time that a company takes to collect payment after a sale.

The listing also describes a data capability that is not tied to either cycle. BlackLine connects financial information across ERPs (enterprise resource planning systems), applications and systems, with the aim of a consistent foundation for AI-powered financial operations.